**Q: Am I right that a virtual microphone in the Zoom Meeting SDK for Windows only takes 48 kHz mono audio?**

No, the format is wider than that. A virtual microphone feeds custom audio into a meeting in place of a real mic, and the Zoom plugin's Windows Meeting SDK guide on sending raw data lists five sample rates for it: 8000, 16000, 32000, 44100 and 48000 Hz. Audio may be mono (1 channel) or stereo (2 channels). The encoding is the fixed part: the guide requires PCM samples, signed 16-bit, little-endian. A stereo file at 44100 Hz therefore meets the required format, provided its samples are 16-bit signed little-endian PCM.